**Pausing to think when a tool reports back**

During a debugging task, Claude might call one tool, read what it returns, and then call another. Each returned result is something Claude had not seen when the task began. On Claude Platform, Claude's reasoning is not confined to the start of such a task: it can also think following every result a tool sends back. The term for this pattern is interleaved thinking.